**`spanBuilder`, `makeCurrent` and `end` around an Anthropic Java SDK call**

`tracer.spanBuilder(...).startSpan()` begins your own OpenTelemetry span, `span.makeCurrent()` makes it the active span, and `span.end()` finishes it. Used together, they wrap an Anthropic Java SDK call so that your span contains the SDK span. The `Scope` is held in try-with-resources, the SDK call goes in the `try` body, and the span is ended in `finally`.

```java
Span span = tracer.spanBuilder("summarize_issues").startSpan();
try (Scope scope = span.makeCurrent()) {
    // SDK call
} finally {
    span.end();
}
```